Students on a forensic-science course platform occasionally see a declined answer even though backup models are configured. The developer needs to know what happened on those calls.

With server-side fallback, the Claude API beta (header `server-side-fallback-2026-07-01`) that retries refused requests on another model, two response fields hold the evidence: `stop_details` and `usage.iterations`, which lists each model that ran, in order.

The most likely finding is a `fallback_message` entry. It shows that a fallback model did run and also declined, so the request needs rephrasing.

The next thing to check is `recommended_model`. When it names a model, that model was rate limited or overloaded. The developer can send the request to that model directly or raise its rate limits.

These are the two likeliest causes of a surviving refusal, though not the only ones.